**How Claude Code greets a newcomer to the long-horizon coding agent demo**

Anthropic's GitHub repository anthropics/riv2025-long-horizon-coding-agent-demo was built for the AWS re:Invent 2025 demo and is now archived and unmaintained. Its CLAUDE.md file gives Claude Code sessions context about the repository, and part of that context is an onboarding flow.

The flow is conditional. Claude Code is told to run it when the user's first message is a greeting such as "hi" or "hello", or "help", "get started", "setup", "how do I use this", or anything else that names no concrete task. A user who arrives with a specific task skips it entirely.

Onboarding opens with version checks on five tools, after which Claude Code reports which are ready:

```bash
aws --version        # AWS CLI v2
docker --version     # Docker
cdk --version        # AWS CDK
gh --version         # GitHub CLI
node --version       # Node.js 18+
```

When a tool is missing, the user is told what to install before anything continues. The next step is a question: "Would you like to deploy the Canopy demo app, or create a new project?" Deploying Canopy is Path A, and creating a project is Path B.

Path B is an interview that ends in a build plan. Claude Code asks what the app does and who it is for, which tech stack the user prefers, and which key features, pages and data models it needs. It reads the skeleton in `prompts/BUILD_PLAN_TEMPLATE.md`, fills in every section to produce `prompts/{name}/BUILD_PLAN.md`, shows the result, and revises it until the user approves. Two companion files are optional: `prompts/{name}/EXAMPLE_TEST.txt` and `prompts/{name}/DEBUGGING_GUIDE.md`.